Lab technicians at a brewery record readings loosely: some are numbers, some are words such as "cloudy", and some are blank. A developer modeling 19 such fields for Claude Fable 5.1 lets each accept more than one kind of value:

```json
{
  "clarity": { "anyOf": [{ "type": "string" }, { "type": "integer" }] },
  "batch_note": { "type": ["string", "null"] }
}
```

Both forms are union types. In structured outputs, the Claude Platform feature that makes output follow a JSON schema, Claude Mythos Preview and models numbered 5.5 or lower allow 16 parameters with union types, counting every `anyOf` and every type array across all strict schemas in the request. Nineteen is over the limit.

The API compiles each schema into a grammar, and unions are especially expensive because they create exponential compilation cost. The developer needs to give at least three fields a single type.